# How to Give Every Student Separate Memory with One Tutoring Agent (Python SDK)

A tutoring service on Claude Managed Agents does not need an agent per student. One agent config can serve everyone, while each student gets a memory store of their own. A memory store (public beta) is a collection of small text files that persists from one session to the next.

**1. Split memory by owner and lifecycle.** The curriculum belongs to the teaching staff and changes rarely. Progress notes belong to one student and change every lesson. Slices like these go in separate stores, and a session can mount up to 8.

**2. Create one store per student** and record its ID in your application.

**3. List both stores when you create the session.**

```python
session = client.beta.sessions.create(
    agent=agent.id,
    environment_id=environment.id,
    resources=[
        {
            "type": "memory_store",
            "memory_store_id": curriculum_store.id,
            "access": "read_only",
            "instructions": "Course outline and worked solutions.",
        },
        {
            "type": "memory_store",
            "memory_store_id": student_store.id,
            "access": "read_write",
        },
    ],
)
```

Only `student_store.id` varies between students; `agent.id` stays the same. The second entry omits `instructions`, which is optional, and spells out `"read_write"` although that is the default. On a self-hosted sandbox, `"read_only"` is enforced by the worker's `write`/`edit` tools and upload path, and `bash` can still alter the local copy.

**4. Resolve the student before the call.** Stores attach only at session creation, since `sessions.resources.add()` does not accept `memory_store`. A flow that opens a session first and identifies the student later cannot add the progress store afterwards; it has to create a session that lists it.

The same layout works with one store per team or per project. Creating the session is a session call, so it uses the `managed-agents-2026-04-01` beta header.